A banned phrase hidden in a claude.ai project's instructions seemed like a good test to a developer at a market research agency. His screening endpoint logged the chat messages but never flagged the phrase.

The endpoint is an AI security server for Inference hooks in a Claude Enterprise organization. What the hooks govern are the inference requests behind a user's conversation or session, and the server gets the transcript of those requests for an allow or deny verdict. System prompts and tool definitions are never included in what is sent.

Content that a user provides outside a message might not be inspected either. That group includes saved preferences, project instructions, project documents and selected code. He should design his rules around message text, tool calls and their results, and text extracted from attachments, and not count on seeing the rest.